**Q: I'm new to building MCP hosts. What should the UI show people before a server's skill gets loaded?**

SEP-2640, the MCP Skills Extension (created 2026-04-23, Final), gives two recommendations and one option. A skill here is a directory with a `SKILL.md` of workflow instructions, served by an MCP server as resources. When presenting one, a host SHOULD indicate which server it originates from. It SHOULD also let users inspect the skill's content before that content is loaded into the model's context. Beyond those, a host MAY require user approval before loading, either for each skill or for each server. Loading approval is optional, but separate mandatory rules still require explicit per-skill approval before a skill causes host-side code execution.